**I've been logging `input_tokens` and `output_tokens` per Managed Agents session and calling it done. Am I missing anything?**

You are missing the cached side of the input. In Claude Managed Agents (beta), a session's `usage` spreads tokens over four fields:

```json
"input_tokens": 5000,
"output_tokens": 3200,
"cache_read_input_tokens": 20000,
"cache_creation": {
  "ephemeral_5m_input_tokens": 2000,
  "ephemeral_1h_input_tokens": 0
}
```

`input_tokens` covers only uncached input across all model calls. `cache_read_input_tokens` counts tokens read from the prompt cache, and `cache_creation` gives cache-creation tokens broken down by cache lifetime. `output_tokens` is the total output across all model calls, so that half of your log is complete. With the numbers above, your log would record 5,000 input tokens and omit 20,000 cache reads and 2,000 cache-creation tokens.